**Can a lower workspace limit serve as an emergency brake?**

*A runaway batch script in one Claude workspace is eating our throughput. Can I cut its requests per minute through the Rate Limits API to slow it down right now?*

It won't act fast enough for that. A workspace rate limit change, sent with `POST /v1/organizations/workspaces/{workspace_id}/rate_limits/{rate_limit_id}` using Admin API credentials, takes effect within about an hour. Until then, the previous values keep governing the workspace's requests, even though the response already shows your new number. Put the lower cap in place ahead of time instead of relying on it mid-incident. Check your platform too: on Claude Platform on AWS, setting workspace rate limits is not available.